**Is the fallback state optional? Go says nothing when I omit it, but Python logged a warning.**

*Both services use the Claude SDK's refusal fallback middleware with the same model list.*

It's optional, and both services behave the same way without it. When you pass no `BetaFallbackState` to the client-side fallback middleware (beta), every request starts at the model that you requested, even if an earlier turn was refused and a fallback model answered.

Only the logging differs. Python, TypeScript, C#, Java, PHP, and Ruby each log one warning about it, and Go logs none, so silence in Go doesn't mean that a state is in place.

To have later requests start at the entry that took over, pass a state. In Go:

```go
state := &betafallback.BetaFallbackState{}
opt := betafallback.WithBetaFallbackState(state)
```